A beekeeping logbook app on Claude Fable 5.1 removes old hive photos once a chat exceeds a size cap. The developer rewrote that logic, compared the same requests as before, and got output identical to the pre-patch run. Her draft release note says the photo problem is solved.

The note outruns the evidence. Preserved thinking on the Claude API invalidates `thinking` blocks that follow an edit such as dropped media, and a fix is measured by the pair diff: `prefix_diff.py` on the two requests where a conversation first broke. An unchanged pair diff has two explanations. Either the diagnosis was wrong, or the slice of test conversations never exercised that code path.

If none of her sample chats reaches the size cap, she has the second case. She extends the slice with chats that do reach it and measures again, without widening the claim.